**When a team asks to deploy an agent, should I just decide whether we allow AI or not? I'm new to this and that seems simplest.**

Anthropic's webinar "Secure the Advantage: A CISO's Guide to Agentic AI" teaches a different approach. It offers a mental model for evaluating agentic use cases, those where an AI system can take actions on its own, that avoids treating a request as a binary "AI yes or no" decision. Instead, you break the request down into pieces you can actually reason about: the specific actions involved, the scopes, and the blast radii, meaning how far the damage could spread if something went wrong. The on-demand session features Jason Clinton, Deputy CISO at Anthropic.